**Just the question, the changes and the answer**

Camille is a technical writer who has Claude Code update dozens of help pages. She doesn't want to scroll past each step; she wants her request, a hint of what was edited, and the reply.

The `viewMode` setting picks the transcript view that a Claude Code session starts in. It has three values:

- `"default"`: the normal transcript, with truncated tool output.
- `"verbose"`: the transcript with full tool output.
- `"focus"`: only the last prompt, a one-line summary of tool calls with edit diffstats, and the final response.

The third matches what Camille wants:

```json
{
  "viewMode": "focus"
}
```

In the terminal, focus view needs the fullscreen renderer, Claude Code's alt-screen display. She can select it by running `/tui fullscreen`, which writes the `tui` key for her.